**The SDK's session update method autocompletes `vault_ids`, so I figured I could attach credentials later. The API answers "Not yet supported". What am I doing wrong?**

The timing is the problem. In Claude Managed Agents (beta), `vault_ids` holds a session's vault IDs, which are references to MCP credentials, and the field is create-only. The SDK does expose a `vault_ids` parameter on session update, but the API rejects it with the "Not yet supported" message you saw.

Attach vaults at the moment you create the session. This matters when you plan to add an MCP server later: `sessions.update()` can change `agent.mcp_servers` on an `idle` session, yet it can't add the vault, so any vault that server will need has to be attached at creation.